Giving a Python Claude Agent SDK agent named workers to delegate to takes two settings on `ClaudeAgentOptions`. First, list `"Task"` among the allowed tools, since that tool is how the main agent invokes a worker. Second, describe each worker with an `AgentDefinition` and store it under its name in a dict. That dict is passed as the `agents` option. The Agent SDK workshop's company-briefing demo sets up a `researcher` and a `fact_checker` this way, with ellipses marking abbreviated parts:

```python
allowed_tools=["Task", ...research tools...],
agents={
    "researcher": AgentDefinition(
        description="Gathers raw information about a company...",
        prompt="You are a thorough research analyst...",
        tools=[...research tools...],
        model="haiku",
    ),
    "fact_checker": AgentDefinition(...),
},
```